`userIdentity.accountId` with the value `915198916910` is one of three matches that together identify the expected access-denied errors in AWS CloudTrail from Anthropic's checks on a customer-managed encryption key (CMEK), on Claude Platform and Claude Enterprise. The other two are:

- `requestParameters.encryptionContext.associatedData`: `Y21lay12YWxpZGF0aW9u`
- `resources.ARN`: `arn:aws:kms:<REGION>:<AWS_ACCOUNT_ID>:key/<KEY_ID>`

A filter has to match all three. Matching only `associatedData` falls short, because any caller can set that value.